The app changes and the eval does not. A developer who wants a Claude-powered app to improve keeps the eval fixed, runs it, studies the cases that failed, edits something in the codebase, and reruns the same eval to see the new score. That sequence makes up a single round, and it is repeated. The name for this repeated run, read, change and rerun cycle is hill-climbing on an eval, available through `/claude-api hillclimb`.